The meal-kit company's developer did what seemed thorough. She added the nutrition site to the agent's list of permitted domains, wrote the exact page address into its standing instructions, and attached a text file of links to the first message. The agent still cannot open the page.

In Claude Managed Agents (beta), the `web_fetch` tool opens only URLs that have already appeared in the session through an accepted source, and none of those three places qualifies. The system prompt doesn't count. The agent's configuration doesn't count either, even when the address is an `allowed_domains` entry. A file attached to a user message is also excluded.

When the agent must fetch a URL that hasn't appeared yet, send it in the text of a user message. Keep the site in `allowed_domains` too, because that list limits which sites `web_fetch` can reach.